Running the pieces of a project at the same time, instead of one after another, is done in Claude Code with subagents, and the pieces are then brought back together. Both halves, the parallel run and the recombination, make up "Split the work," one of the activities in Anthropic's Claude Code, Level 2 workshop.